**`managed-agents-2026-04-01`**

`managed-agents-2026-04-01` is the beta header for Claude Managed Agents. The SDK sets it automatically on all `client.beta.agents.*` and `client.beta.sessions.*` calls. Multiagent sessions, where a coordinator agent delegates to subagents, need no additional header. In this Python SDK call, `agent` and `env` are an existing agent and environment, no header is passed, and the budget amount is in cents, so `"2500"` is a $25.00 cap.

```python
session = client.beta.sessions.create(
    agent=agent.id, environment_id=env.id, async_tools={"type": "enabled"},
    budget={"type": "limit", "max_list_cost": {"amount": "2500", "currency": "USD"}},
)
```